**What a session-level listener sees of a Managed Agents workflow run**

A client reading only the session-level stream in Claude Managed Agents (beta) can follow most of a workflow run, the server's execution of an agent-written program. Tool calls waiting on the client are cross-posted there, as for any child thread, and run-level news arrives as `workflow_run.*` events. Running, idle and terminated status changes appear for every run thread. The prompt given to a thread does not; finding that `agent.thread_message_received` event means reading the thread itself. To tie a new thread to its run, read `workflow_run_id` on `session.thread_created`.